# Worked example: exporting Claude Office add-in data before a Windows cache clear

An administrator plans to clear the Office add-in cache on a user's Windows machine. The README of Anthropic's claude-for-msft-365-install plugin (repository anthropics/financial-services) advises exporting the user's Claude Office add-in data first. Its reason is that `Wef` contains the add-in's storage in addition to the manifest cache, and it singles out Windows for this warning. The same advice holds before a machine is rebuilt.

The administrator starts by running the plugin's PowerShell export script with no arguments, which only prints what it found:

```powershell
.\scripts\export-addin-data.ps1
```

Next comes the export itself, with a destination folder named:

```powershell
.\scripts\export-addin-data.ps1 -Out "$env:USERPROFILE\claude-export"
```

Neither run alters Office. The export scripts are read only: they read Office's storage, write solely to the folder that was named, and never modify, move, or delete anything in Office.

The resulting `claude-export` folder needs careful handling. Alongside conversation text it holds sign-in credentials and connector tokens, so the README says to treat the output folder as a secret. With the copy made, the administrator goes on to clear the cache.

Had the machine been a Mac due for a rebuild, the equivalent pair of commands would be these, where the first lists the data and the second exports it:

```bash
./scripts/export-addin-data.sh
(umask 077; ./scripts/export-addin-data.sh --out ~/claude-export)
```